A developer runs a Ruby job that labels incoming helpdesk tickets for a phone repair chain. The task seems too simple for reasoning, so she sends `thinking: { type: "disabled" }` to Claude Sonnet 5.6. The Claude API returns a 400. She lowers the effort level and gets the same error, then tries a small thinking budget and gets it again.

Thinking cannot be switched off on this model. On Claude Opus 5.6, Claude Sonnet 5.6 and Claude Opus 5.5 it is always on: `{ type: "disabled" }` returns a 400 at every effort, and so does a thinking budget.

Two request forms are accepted and are equivalent. With the Anthropic Ruby SDK she can leave `thinking` out of `client.messages.create`, or pass `thinking: { type: "adaptive" }`. To change how deeply the model thinks about a ticket, she uses `output_config.effort`.